**Q: Mods sound fun for individuals, but what would a team actually build with them in Claude Code?**

Anthropic gives three examples of controls and functionality that teams can build with mods, the small TypeScript functions that change how Claude Code works. The first is CI/CD status: a mod can show the pipeline's status in a pane beside the conversation and update it as builds pass or fail. The second is a production safeguard, where a mod requires confirmation before any command touches production config. The third is audit logging: a mod that loads first can record every call that every other mod makes.